The pitch-deck skill's content mapping reference, in Anthropic's anthropics/financial-services repository, gives four options for a template that requires more data than is available. The gap can be flagged explicitly for user review, or that part of the template can be marked "Data not available" with an explanation. Additional sources can be searched if appropriate, and a template adjustment can be recommended if the data doesn't exist. The reference adds a prohibition: "Do not: Fabricate data or make unsupported estimates."